Three resources have to exist in your AWS account before Anthropic can deliver Sealed Safety Data there: a bucket, a KMS key, and IAM roles. You can build them one by one with tooling of your own, or run a single setup file that produces all three, using CloudFormation or Terraform. Together they are the AWS side of customer-owned storage on Amazon S3, which belongs to Enterprise Frontier Safeguards (EFS) and is in beta.